A single-select enum in a Model Context Protocol (MCP) form mode elicitation schema lets the user choose one value from a list. In the 2026-07-28 specification it has `"type": "string"` and takes one of two forms. Without titles, it lists values in `enum`. With titles, it uses `oneOf`, where each option pairs a `const` value with a `title`.

```json
{ "type": "string", "enum": ["Red", "Green", "Blue"], "default": "Red" }
```

```json
{
  "type": "string",
  "oneOf": [
    { "const": "#FF0000", "title": "Red" },
    { "const": "#00FF00", "title": "Green" },
    { "const": "#0000FF", "title": "Blue" }
  ],
  "default": "#FF0000"
}
```